**Where to run `validate-store`**

`cma-server validate-store`, the secret manager check for self-hosted Claude Managed Agents, runs where the server runs and with the server's environment. On a host, the command is:

```bash
./cma-server validate-store -config /etc/cma-server/config.yaml
```

With Docker Compose, run it in the server's container, and replace `linux_amd64` with `linux_arm64` on Arm:

```bash
docker compose exec cma-server /opt/cma-server/bin/linux_amd64/cma-server validate-store -config /etc/cma-server/config.yaml
```

On Kubernetes, run the same command as a Job under the server's service account.